**Q: My colleague's hillclimb report has judge explanations and attachments, and mine has neither. Is there a display setting I missed?**

The difference comes from the data in each `state.json`, the file from which the hillclimb eval renderer in the Claude API skill builds `report.html`. The renderer shows every optional field that is present in that file and hides every one that is absent. Your colleague's state includes judge explanations and attachments, so they appear. Yours doesn't, so those parts stay hidden. The same rule governs reps (repeated runs), data splits and confidence intervals (CIs). To see any of them, have your adapter, the stage that reads the run directory, write them into the state.